**Chicken-and-egg problem: my Claude Tag gateway isn't deployed yet, but I need the issuer and key values to configure it. Do I have to register it first?**

You don't. On the **Federated agent access** page, go to **Gateways** and click **Connect a gateway**. The **Set your gateway to accept these values** card appears as soon as the dialog opens and doesn't depend on the gateway's address.

Copy four rows from it: **Issuer**, **JWKS URL**, **Subject prefix** and **Control subject**. The card also shows **Tenant ID for tokens**, your organization ID, which tokens carry in their `tenant` claim.

Then click **Cancel**. Configure and deploy the gateway with those values, and come back to register it afterward.